**After turning on prompt caching for our Claude API classifier, the bill fell a lot, but the stopwatch barely moved. Did we misconfigure it?**

Not necessarily. Prompt caching targets the wait caused by a long prompt being read again on every call. On a short prompt, the gain in seconds can be too small to see, even where the cost saving is large. If your classifier's prompt is short, your result is plausible for a correct setup.

If the prompt is long, check its order. Static content has to come first, because anything dynamic placed above the cache breakpoint, the point that marks the end of the cached prefix, is read cold. Move values that change per request below the breakpoint, then time the old and new setups in the same run.